**Q: What is the clinical-note-extract skill in Anthropic's healthcare repo?**

It is a skill in the healthcare plugin of Anthropic's anthropics/healthcare GitHub repository, and its SKILL.md names it `clinical-note-extract-skill`. You give it clinical notes and a schema that you define, listing the variables you want, and it returns structured data. Two rules shape that output. Every value it extracts comes with a span citation, meaning the verbatim passage of the note that the value was read from. Every variable the note does not contain comes back as an explicit null instead of a guess. The skill's own description calls these properties "span-level provenance and null-safety".